# How three variations change the five sign-in steps

Sign in with Claude, a Beta Service whose endpoints and parameters can change, runs in five steps on each click. Step 1 redirects the browser with a code challenge. Step 2 checks the callback, Step 3 exchanges the code, Step 4 validates the ID token, and Step 5 creates or links the account. Three common variations each touch different steps.

**Wanting a refresh token affects Steps 1, 3 and 5.** A refresh token brings a new ID token without another visit to Claude. First enable **Offline access** on the app's **Permissions** tab. In Step 1, extend `scope` with `offline_access`, so that `"openid email"` becomes `"openid email offline_access"`. The approval page then asks the user to let the app keep this access without signing in again. In Step 3, the response gains a `refresh_token`. In Step 5, that token is stored with the user's `sub`, replacing any earlier one.

**Replacing a library's token request affects Steps 2 and 4.** The change is made to Step 3, but an authentication library might then stop checking `state` and `iss` on the callback and stop validating the ID token, signature included. NextAuth.js v4 behaves this way. Where the library skips these checks, you write them yourself.

**Pushing the values as a public client affects Step 1.** In a pushed authorization request (PAR), the values are posted to `https://auth.claude.com/v1/oauth/par` to keep them out of the browser, normally with a client assertion, a short-lived JWT from your identity provider. A public client has no assertion, so its request contains neither `client_assertion_type` nor `client_assertion`.